**Wrap first, then list: multiple repos in Java**

Preparing more than one GitHub mount for a Claude Managed Agents session (beta, Java SDK) takes two steps. First, each repository description built with `BetaManagedAgentsGitHubRepositoryResourceParams.builder()` is turned into a session resource entry. Second, those entries are passed to `java.util.List`'s `List.of(...)`. The method that performs the first step is `SessionCreateParams.Resource.ofGitHubRepository(...)`.

```java
import java.util.List;

var resources = List.of(
    SessionCreateParams.Resource.ofGitHubRepository(BetaManagedAgentsGitHubRepositoryResourceParams.builder()
        .url("https://github.com/org/web")
        .mountPath("/workspace/web")
        .authorizationToken("ghp_your_github_token")
        .build()),
    SessionCreateParams.Resource.ofGitHubRepository(BetaManagedAgentsGitHubRepositoryResourceParams.builder()
        .url("https://github.com/org/worker")
        .mountPath("/workspace/worker")
        .authorizationToken("ghp_your_github_token")
        .build()));
```